A bus tour operator's developer wants a fast, inexpensive call that labels each traveler message as a complaint, a tracking question or a refund request. The first draft creates a new API client for every ticket and buries the model name deep inside the function.

Anthropic's Python ticket routing example defines the client and the model once, outside the classification function, and makes a single Messages API request inside it:

```python
import anthropic

client = anthropic.Anthropic()
DEFAULT_MODEL = "claude-haiku-5-5"


def classify_support_request(ticket_contents):
    classification_prompt = f"""... <request>{ticket_contents}</request> ..."""
    message = client.messages.create(
        model=DEFAULT_MODEL,
        max_tokens=2048,
        output_config={"effort": "low"},
        messages=[{"role": "user", "content": classification_prompt}],
    )
```

The whole prompt, shortened here, travels as one `user` message, with `max_tokens` at 2048. Claude Haiku 5.5 is the fastest and most cost-effective current model, and at `low` effort, set through `output_config`, it handles simple, high-volume requests such as classification.